Shopify and Stripe are two additional data sources for the content-strategy skill in Anthropic's Small Business plugin, which otherwise pulls sales data from QuickBooks, PayPal or Square to build a 30-day content brief. The file `reference/v2_sources.md` holds the mapping. Shopify supplies per-SKU velocity, variant performance and product images, and those images flow straight into asset generation downstream. Stripe supplies subscription and recurring revenue, where relevant.